The managing director of a catering company has ten minutes between meetings, and her developer wants to hand her a checklist so that the adoption report can finally pull real numbers. She is the primary owner of the company's Claude Enterprise organization, the only role that can turn on the Claude Enterprise Analytics API and create its keys.

The checklist for creating an Analytics API key reads:

1. In claude.ai, open **API** under **Organization settings** (https://claude.ai/admin-settings/api-access).
2. Turn on the **Analytics API** toggle.
3. In the **Keys** section, click **Create key**.
4. Name the key, select the `read:analytics` scope, and click **Create**.
5. Copy the displayed secret and store it in the company's secrets manager.

The developer's report then sends that key in the `x-api-key` header to fetch engagement and adoption data.